**When a claude.ai plugin and your installed plugin share a name in a cloud session**

A plugin you installed yourself is never overridden by a same-named plugin synced from claude.ai in a Claude Code cloud session. This behavior arrived on August 21, 2026, in version 2.1.239. That version also gave synced plugins a recognizable label and let you switch them off or on from the command line by addressing them with it:

```
claude plugin disable <name>@synced
claude plugin enable <name>@synced
```

The label that identifies such a plugin is `name@synced`.